**Tracing a row back to Infor M3**

Claude for Manufacturing joins data from a plant's systems and exports, and rows from Infor M3 are labelled so that their origin is visible. A reference gives the system, a colon, the record type, a slash and the identifier, so a delivery is written `infor_m3:delivery/<id>` and a manufacturing order `infor_m3:mo/<id>`. The general pattern is `infor_m3:<record>/<id>`, and the row's `source_system` value is `infor_m3`.